Where does the code say "this is plain text"? A developer on a climbing gym's route-planning app has two uploads for Claude: a wall inventory saved on disk and a list of member route requests assembled in a variable. Both should be labelled as text.

With the Claude Files API and the Anthropic PHP SDK (0.43.0 or later, no beta header), the label belongs on the `FileParam`, the object that wraps upload content. Its two builders, `fromResource()` for an open file handle and `fromString()` for content in memory, each take a `contentType:` named argument.

```php
use Anthropic\Core\FileParam;

$walls = $client->files->upload(
    file: FileParam::fromResource(fopen('walls.txt', 'r'), contentType: 'text/plain'),
);

$requests = $client->files->upload(
    file: FileParam::fromString($content, 'requests.txt', contentType: 'text/plain'),
);
```

For these text files, the value is `'text/plain'` in both calls.